**Q: Quickest way to confirm my Anthropic API key works in Python, and see how many tokens the call used?**

Send one small message. The Claude Cookbook's "Introduction to Claude Skills" notebook (October 14, 2025) does this with the Python SDK, where `client` is `Anthropic(api_key=API_KEY)` and `MODEL` defaults to `claude-sonnet-4-6`:

```python
response = client.messages.create(
    model=MODEL,
    max_tokens=100,
    messages=[
        {"role": "user", "content": "Say 'Connection successful!' if you can read this."}
    ],
)
print(response.content[0].text)
print(response.usage.input_tokens, response.usage.output_tokens)
```

The reply text is in `response.content[0].text`. Token counts come from `response.usage.input_tokens` and `response.usage.output_tokens`. This check uses the regular `client.messages.create()`, whereas the notebook's Skills requests use `client.beta.messages.create()`.